`agent_toolset_20260401` can share a `tools` array with an `mcp_toolset` entry in Claude Managed Agents (beta, `anthropic-beta: managed-agents-2026-04-01`). This `POST /v1/agents` body for an agent named "MCP Agent" on `claude-opus-5-6` uses both:

```json
{
  "name": "MCP Agent",
  "model": "claude-opus-5-6",
  "mcp_servers": [
    { "type": "url", "name": "my-tools", "url": "https://my-mcp-server.example.com/sse" }
  ],
  "tools": [
    {
      "type": "agent_toolset_20260401",
      "default_config": { "permission_policy": { "type": "auto" } },
      "configs": [
        { "name": "web_fetch", "enabled": false },
        { "name": "web_search", "enabled": false }
      ]
    },
    { "type": "mcp_toolset", "mcp_server_name": "my-tools" }
  ]
}
```

The toolset's `default_config` selects the `auto` permission policy, under which a tool call can pause for your approval. Answer `deny` when the run is unattended, and never `allow` every paused call. Its `configs` switch off `web_fetch` and `web_search`.